**The two-instance method for building Agent Skills**

The Claude A / Claude B method is the most effective process for developing an Agent Skill, and it involves Claude itself. Claude A is the instance that works with the developer to design and refine the Skill's instructions. Claude B stands for other instances, started fresh with the Skill loaded, that test those instructions on real tasks. The method works because Claude models can do two things: write effective instructions for agents, and identify what information an agent needs.